An operations engineer at an online auction house is paged on launch day. Bidders can't enter the live video room, because their browsers refuse the request that fetches the joining credential from the company's backend. He has to pick a fix.

The room is built on the Zoom Video SDK for Web, and the failing call goes to the signature endpoint, the backend address that provides the signature passed to `join()`. For a CORS error there, the Zoom plugin's web reference (anthropics/knowledge-work-plugins) lists three solutions:

1. Use an nginx proxy to serve the endpoint from the same origin as the frontend. This is the one it recommends.
2. Configure CORS on the backend with explicit origins.
3. Ensure that both frontend and backend use HTTPS.

These match the cause it gives, which is an HTTPS frontend calling an HTTP backend or a backend on a different origin.